**Q: I want to contribute a skill to anthropics/financial-services. Do I drop it straight into the folder of the agent that will use it?**

No, a new skill goes in the vertical plugin, under `plugins/vertical-plugins/<vertical>/skills/`. Skills in Claude for Financial Services are authored once in the verticals, and each agent bundles a synced copy of the ones that it needs. After adding the skill, run the sync script to propagate it to any agent that bundles it:

```bash
python3 scripts/sync-agent-skills.py
```

The content of the anthropics/financial-services repository is markdown and YAML. Contributions follow a simple path: fork the repository, edit the files and open a pull request.